**Staging replays thinking fine and production drops it, yet the payload hashes match. Where else can I look?**

Compare the beta headers in the two environments, and across the turns of an affected conversation. Request headers generally sit outside the prefix that the Claude API compares under preserved thinking, meaning the conversation that precedes a replayed `thinking` block. One kind of header is an exception: a beta that makes the API inject a tool server-side, such as code execution or the web-search fallback.

Such a beta changes the tool set while the body stays identical, so a body hash cannot reveal it. If a proxy or config flag enables that beta on some requests of a conversation and not on others, the prefix check sees different tools.